**Supplying the resumption beta by hand**

A batch, a `count_tokens()` call, or a request that sets its own `thread` value may need the `resumption-2026-10-08` beta. In the Anthropic Python SDK, the way to enable it for those requests is to list it in `betas`.

The manual step is needed even on a client configured for automatic resuming. All three request types fall outside the scope of `BetaAutoResumeMiddleware`, the middleware that otherwise continues a turn after it stops at `max_tokens`, the server timeout or `pause_turn`.